`hooks/stop-hook.sh` in the ralph-loop Claude Code plugin detects completion from the transcript. It reads `.transcript_path` from the hook input with jq, takes the last `"role":"assistant"` line and joins its text content into `LAST_OUTPUT`. If `completion_promise` is non-empty and not "null", perl extracts the text inside `<promise>` tags, and an exact match ends the loop.

```bash
if [[ "$COMPLETION_PROMISE" != "null" ]] && [[ -n "$COMPLETION_PROMISE" ]]; then
  PROMISE_TEXT=$(echo "$LAST_OUTPUT" | perl -0777 -pe 's/.*?<promise>(.*?)<\/promise>.*/$1/s; s/^\s+|\s+$//g')

  if [[ "$PROMISE_TEXT" = "$COMPLETION_PROMISE" ]]; then
    echo "✅ Ralph loop: Detected completion"
    rm "$RALPH_STATE_FILE"
    exit 0
  fi
fi
```